Priya runs Claude Code through her company's gateway, where the model accepts fewer output tokens than Claude Code asks for. After an update, her requests failed with a `max_tokens` error that had earlier resolved itself.

The version explains it. Claude Code 2.1.326 added an automatic retry at the limit named in a `max_tokens` error. Claude Code 2.1.329 (November 19, 2026) removed that retry and advised anyone behind a gateway whose model takes fewer output tokens to set the environment variable `CLAUDE_CODE_MAX_OUTPUT_TOKENS` to that limit. One day later, 2.1.330 (November 20, 2026) reverted the removal, so the automatic retry came back for cases where `max_tokens` exceeds a model's or gateway's limit.

Priya checks her installed version:

```
claude --version
```

On 2.1.329 she sets `CLAUDE_CODE_MAX_OUTPUT_TOKENS` to her model's limit. Moving to 2.1.330 gives her the retry again.